A finance partner at a medical device firm has seen projects end in arguments over whether they worked, and she wants to avoid that with an upcoming AI trial. Anthropic's "Enterprise AI Transformation Guide for Life Sciences" advises setting concrete success metrics before launching any pilot, and says stakeholders should understand and accept them. The metrics typically span five dimensions. Adoption tracks how many people use the tools and how often. Efficiency documents time saved and productivity gains. Quality confirms that outputs meet the organization's standards. Scientific and regulatory impact tracks outcomes that matter, such as faster discovery timelines. Satisfaction captures the user experience. Her task is to get agreement on measures across these five ahead of the launch date.